Balyasny Asset Management treats AI safety as a product and operating-model question, not as a one-time model-selection exercise, according to Chief AI Officer Charlie Flanagan in September 2026. The firm puts controls around the model rather than assuming the model itself is the control. It uses approved data boundaries, least-privilege access, tool-level permissions, logging and traceability, human review for material outputs, and clear escalation paths for edge cases. It also tests adversarial and failure scenarios before broadening access.